For a Team or Enterprise member without billing access, `/usage-credits` typed in a foreground Claude Code terminal session can prompt for confirmation and then send a request to the organization's admins. Before v2.1.211, the request went out with no confirmation step. Repeating the command while the request awaits an admin produces a notice that one was already sent, not a duplicate. Once an admin dismisses the request, running the command sends a fresh one; before v2.1.222, a dismissed request blocked new ones too.